A survey-analysis company has a shared HTTP helper for user profile calls to the Claude API, and it always attaches a beta whose name begins with `user-profiles-`. A developer plans to reuse it to flag a customer as eligible for zero data retention (ZDR), then read the flag back in a nightly report.

Marking has its own header rules. The `POST /v1/user_profiles/{id}` request must carry this beta, and must omit any beta starting with `user-profiles-`:

```text
anthropic-beta: platform-efs-attestation-2026-11-05
```

The SDK and the CLI send this beta automatically for the eligibility list requests, but marking is different: the developer calls the beta method and passes the beta explicitly. A missing header yields a `400`.

The update response shows the mark in `policy_attestations`. The nightly report needs the same beta header when it retrieves the user profile to read the mark.